**Archived workspaces in List Telemetry Destination Workspaces**

List Telemetry Destination Workspaces, the Claude API endpoint at `GET /v1/organizations/telemetry_destinations/{destination_id}/workspaces`, includes archived workspaces in the list that it returns. The endpoint reads the workspace list of the telemetry destination named by `destination_id`, newest entry first. A workspace's presence in the response therefore doesn't show that the workspace is unarchived.